To see which skill, plugin, agent or MCP server accounts for Claude Code usage and estimated cost, a team can route telemetry into an existing tool like Google Cloud Monitoring. The data travels over OTLP, the OpenTelemetry Protocol. It may pass through an OpenTelemetry collector, or the Claude apps gateway may relay it when centralized configuration is wanted. The data itself consists of the OpenTelemetry metrics and events emitted by Claude Code.